**The one model that doesn't make the move**

A debate-practice app lets students argue for an hour while earlier rounds are boiled down out of sight. It offers every model that can do this on the Claude API, and now plans a second deployment on Claude Models on Google Cloud (Google managed) or Microsoft Foundry (hosted on Anthropic).

The app relies on background compaction (beta, header `compact-2026-09-04`), which requests a summary while the chat continues and swaps it in on arrival. Both candidate platforms list the same models for it as the Claude API, with one exception: Claude Mythos Preview. That model supports background compaction on the Claude API alone, and no other platform lists it. The second deployment can keep 17 of the 18 options and must drop Mythos Preview from this feature. Microsoft Foundry (hosted on Azure) is a separate case with a shorter list.